**I set up a Claude Code cloud environment in my browser. Do I have to recreate it for my phone and the terminal?**

No. Claude Code uses the same cloud environments no matter where you start a cloud session. That covers six places:

- the Desktop app
- the Claude mobile app
- your browser at claude.ai/code
- the terminal, with `claude --cloud`
- cloud scheduled tasks
- Claude Tag

A cloud environment holds a session's network access, environment variables, network secrets, and setup script, so there is no separate mobile or terminal version of those settings to maintain. All six of these surfaces can also route a session to a self-hosted environment. Cloud sessions require a Pro, Max, Ultra, or Team plan, or an Enterprise seat that includes Claude Code.